An office administrator at a 30-lawyer firm has been told by a partner, "We need rules for this generative AI stuff." He has the ai-governance-legal plugin from Anthropic's claude-for-legal repository and wants to know what to type.

The plugin's policy-starter skill handles requests such as "draft an AI policy", "we need an AI policy", "build an AI usage policy" or "our firm needs a GenAI policy". He can run it bare or add an optional scope hint, for example 'firm-wide', 'legal team only' or 'update existing'. The skill's own examples look like this:

```
/ai-governance-legal:policy-starter
/ai-governance-legal:policy-starter "we need an AI policy for our 30-lawyer firm"
/ai-governance-legal:policy-starter "update our existing policy for the 2026 state AI laws"
```

The second line matches his situation. The result is a draft for attorney review, which he would hand back to the partner.